**How many round trips does a desktop task take?**

The number isn't set in advance. On the Claude API with the computer use toolset (`computer_toolset_20260801`), one reply might ask for a screenshot, the next for a click and some typing, and a later one for nothing on the desktop at all. Your application executes whatever was requested, returns the `tool_result` blocks, and calls the API again. It stops repeating only once a reply holds no calls to the toolset's member tools. This repeat-until-no-calls structure is called the agent loop.